**`client.messages.create` in the Anthropic SDK for TypeScript**

`client.messages.create` sends a request to the Claude API from the Anthropic SDK for TypeScript. A basic call passes three fields, `max_tokens`, `messages` and `model`, and is awaited. The reply is then available on the `content` property of the returned message.

```js
import Anthropic from '@anthropic-ai/sdk';

const client = new Anthropic({
  apiKey: process.env['ANTHROPIC_API_KEY'],
});

const message = await client.messages.create({
  max_tokens: 1024,
  messages: [{ role: 'user', content: 'Hello, Claude' }],
  model: 'claude-opus-5-6',
});

console.log(message.content);
```